**AGENTS.md support in Claude Code**

AGENTS.md became a file that Claude Code reads for project instructions in version 2.1.277, released September 18, 2026. The support came with a condition: Claude Code read AGENTS.md in place of CLAUDE.md when the project had no CLAUDE.md. The release made the behavior adjustable, with the option placed under "Project instructions" in `/config`.